# Agents, Skills and Hooks Compared in One Sample Plugin

The Claude Code plugin enterprise-devops is an invented sample from the plugin-structure skill's advanced example (plugin-dev plugin, anthropics/claude-plugins-official). It arranges agents, skills and hooks differently, both on disk and in its `plugin.json` manifest.

| Component | Grouping on disk | Entry in `plugin.json` |
|---|---|---|
| Agents | Markdown files grouped by role | `"agents": ["./agents/orchestration", "./agents/specialized"]` |
| Skills | One directory per skill | No `skills` field |
| Hooks | One configuration file plus scripts grouped by purpose | `"hooks": "./hooks/hooks.json"` |

Agents fall into two roles. The `agents/orchestration/` folder contains deployment-orchestrator.md and rollback-manager.md. The `agents/specialized/` folder contains kubernetes-expert.md, terraform-expert.md and security-auditor.md. The manifest lists both folders in an array.

Skills are directories rather than single files. Beneath `skills/`, the kubernetes-ops, terraform-iac and ci-cd-pipelines directories each hold a `SKILL.md` and a `references/` folder. Some carry more: `examples/` appears in two of them and `scripts/` in kubernetes-ops alone. Of the three component types, skills are the one that this manifest does not mention.

Hooks are split between `hooks/hooks.json`, which holds the configuration, and shell scripts under `hooks/scripts/`. Those scripts sit in three folders. Security scripts such as scan-secrets.sh go in `security/`, quality scripts such as verify-tests.sh go in `quality/`, and workflow scripts such as notify-team.sh go in `workflow/`. The manifest refers to the configuration file with one string, the same style it uses for the MCP server configuration in `"mcpServers": "./.mcp.json"`.

The agent array and the hook string follow one convention: their paths are relative and start with `./`, like all component paths in the manifest.